**Briefing: "Same model, three different worlds: Japan, India, Australia"**

*What it is.* "Same model, three different worlds: Japan, India, Australia" is a session on the program of Anthropic's Code with Claude event. It was planned as a moderated conversation among builders from different regional communities.

*The premise.* Anthropic's description of the session sets up a contrast. Claude, it says, is identical in Tokyo, Mumbai and Melbourne, yet what gets built with it looks completely different. The title carries the same idea: one model, three countries, three distinct scenes.

*The agenda.* Three builders who anchor their local Claude communities were billed to compare "ground truth" from their scenes, meaning first-hand accounts of what is happening where they work. Anthropic named four questions for them:

1. Who is actually building?
2. What is taking off in each region?
3. What is still missing?
4. What should get built next?

The first two questions describe present activity, while the last two look at gaps and at future work.

*The people.* Four names appeared on the listing: Jason Bigman of Anthropic, Rye Smith of Spruik Co., Sumeet Doshi of HaemoLink and Yuta Hayashi of Determinant, Inc. One of the four was listed under Anthropic, and the other three under separate companies.